The Claude Platform learning resources number five, and each serves a different need. Quickstarts are deployable applications built with the Claude API. Courses give step-by-step lessons on building with Claude. The Claude Cookbook holds replicable code samples and implementations. Use case guides are in-depth production guides for common use cases. The Glossary covers key terms and concepts for working with Claude and language models.